**What fields can I put on the computer use toolset entry?**

*I'm adding computer use to a Claude API request. What goes in the `tools` entry besides the type?*

The entry for the computer use toolset takes four parameters. Only `type` is required, and its value is `computer_toolset_20260801`. The other three are optional: `configs` holds settings for individual member tools (actions such as `screenshot` or `zoom`), `cache_control` sets a prompt caching breakpoint at the toolset definition, and `allowed_callers` has a single accepted value for this toolset, `["direct"]`.

The smallest valid entry is therefore just the type:

```json
{ "type": "computer_toolset_20260801" }
```

That one line gives Claude all 17 member tools, which your application executes in an environment you control.